**Where ratings and curation of MCP servers come from**

Extra security checks, ratings and curated selections of Model Context Protocol (MCP) servers can be layered on top of the official server metadata. The MCP Registry, which is in preview, keeps that metadata deliberately unopinionated and counts on other parties to scan server code. The services able to supply such additions are the aggregators and marketplaces downstream of the MCP Registry, which pull its metadata through the MCP Registry API. Community ratings are one example of the additional metadata an aggregator can provide.